**Q: Batch is dominating my MultiVI result. I left the batch argument at its default. Could that be the problem?**

It could, and it is the thing to check. The troubleshooting table in the MultiVI reference of the scvi-tools skill (bio-research plugin, anthropics/knowledge-work-plugins) has a "Batch dominates" entry. It gives strong technical effects as the cause, and its fix is to ensure `batch_key` is set. `batch_key` is the name of the column that records each cell's batch. In the reference's `analyze_multiome` function it defaults to `None`, so you have to pass it yourself, as the usage example does:

```python
mdata, model = analyze_multiome(
    adata_rna,
    adata_atac,
    batch_key="sample"
)
```

The function forwards that value to `scvi.model.MULTIVI.setup_mudata` when it registers the data.